**Everything passes on my laptop, then a feature quietly does nothing once it's live. Is that the kind of bug Claude's automated debugging is meant for?**

That is the scenario it targets. Automated debugging with Claude addresses production-only errors, where an application works in development and fails after deployment. The Claude with Amazon Bedrock course uses a chatbot as its example. During local testing, the chatbot answered questions and generated spreadsheets with fake data as expected. When the same code was deployed to AWS Amplify and given identical tests, spreadsheet generation failed silently: the request went through, but no data appeared. An automated debugging workflow hands failures like that to Claude, which analyzes the production logs and attempts a fix.